At run time, a federated Google Cloud workload hands over its Google identity token and receives a short-lived Claude API access token in return. That trade depends on two earlier pieces of setup. Anthropic must have Google's issuer, `https://accounts.google.com`, registered, and the workload's Google service account must be bound to an Anthropic service account. Issuer registration, account binding and token exchange together make up Workload Identity Federation (WIF) for Google Cloud.